**Can a running Managed Agents session gain or drop a memory store?**

No. Once a Claude Managed Agents session has started, its set of memory stores is fixed, because adding or removing one mid-session isn't supported. Memory stores (in beta) are the persistent document collections that let an agent remember things between sessions. Unlike file resources, they are limited to creation-time attachment. To give an agent a store, list it in the `resources` array of the request that creates the session.